# Translation notes: rewriting a C# Claude client in Go

A developer is porting a chat tool from the C# `Anthropic` package v13 to the Claude Go SDK v2. Both use API version `2026-10-21`, and both define `MessageParam`, the type of one request message, as a union with a type per role. They express the union differently.

**Constructing a message.** C# lets the role's class stand in for the union through an implicit conversion:

```csharp
Messages = [new UserMessageParam { Content = "Hello, Claude" }],
```

The form `new UserMessageParam("Hello, Claude")` also works. The v12 style `new() { Role = Role.User, Content = "Hello, Claude" }` is obsolete, because the `Role` enums in `Anthropic.Models.Messages` and `Anthropic.Models.Beta.Messages` were removed.

A Go struct literal puts a pointer in the union field for the role: `OfUser` (`*UserMessageParam`), `OfAssistant` (`*AssistantMessageParam`) or `OfSystem` (`*SystemMessageParam`).

```go
anthropic.MessageParam{OfAssistant: &anthropic.AssistantMessageParam{
	Content: blocks,
}}
```

An older Go example that reads `anthropic.MessageParam{Role: anthropic.MessageParamRoleAssistant, Content: blocks}` is v1 code. Leave `Role` out in v2, where each type marshals its own. The request JSON stays as in v1, other than key order in a beta system message.

**Branching on the role.** Go v2 has no role constants to port a comparison to, since `MessageParamRole` and `BetaMessageParamRole` were removed with their constants. Check a field:

```go
if message.OfUser != nil {
	blocks = message.OfUser.Content
}
```

For a log line, `message.GetRole()` yields a pointer to a `string`. It is `nil` if no field is set, so test it before dereferencing.

**Converting with `mcp.ToMessage`.** The Go port needs an error path here. Given a role other than `user` or `assistant`, v2 returns an `*mcp.UnsupportedValueError`, whereas v1 copied any role through.